Every desktop tool you implement for the Anthropic Python SDK's beta computer toolset has the same method shape: after `self` come a `context` of type `BetaToolsetCallContext` and an already parsed `input`. These two methods belong to a `BetaAbstractComputerToolset20260801` subclass whose `self.backend` reaches the desktop:

```py
def screenshot(self, context: BetaToolsetCallContext, input: BetaComputerScreenshotInput) -> BetaScreenshotResult:
    return BetaScreenshotResult(data=self.backend.png_base64())

def type(self, context: BetaToolsetCallContext, input: BetaComputerTypeInput) -> None:
    self.backend.type(input.text)
```

To learn what a given tool must do, read the docstring of its input class, which serves as the contract. Those classes live in `anthropic.types.beta` and are named `BetaComputer<Tool>Input`.